Students at a coding bootcamp submit homework to a feedback tool whose prompt includes "don't nitpick," added so that beginners wouldn't be buried in comments. Since the move to Claude Opus 4.8, the comments are nearly always correct, yet instructors keep spotting small real bugs that went unmentioned.

That phrase is the likely explanation. Claude Opus 4.8 might obey instructions such as "don't nitpick," "be conservative" or "only report high-severity issues" more faithfully than earlier models did. It might examine the code with equal thoroughness, identify the bugs, and then leave out whatever it judges to be under the stated bar, especially lower-severity bugs. Precision, the fraction of reported findings that are real, typically rises. Measured recall, the fraction of real bugs reported, can drop even though the model's bug-finding ability has improved. The tool's developer can replace the phrase with a concrete reporting threshold.